**Why `content` is `null` after creating a memory on Amazon Bedrock**

After creating a memory (a text document at a path in a memory store) through the beta Create a Memory endpoint of the Claude API on Amazon Bedrock, you may find `content` returned as `null` even though the request body held text. This is the default response shape for create operations, which leave the text out unless asked for it. The cause is the `view` query parameter falling back to `basic`; adding `view=full` brings the text back in the response.

```
https://bedrock.$AWS_REGION.amazonaws.com/anthropic/v1/memory_stores/$MEMORY_STORE_ID/memories?view=full
```